**The `workflow_run.*` event family**

The `workflow_run.*` events of Claude Managed Agents (beta) trace a workflow run, which is one execution of a program an agent wrote to run many agents. `workflow_run.created` begins the series and `workflow_run.status_ended` finishes it. Between them, `workflow_run.status_running` reports work starting or resuming, `workflow_run.status_idle` reports a pause, `workflow_run.phase_started` and `workflow_run.phase_ended` mark named stages, and `workflow_run.error` reports errors. For that entire stretch the run counts as open, whether it is running or idle.